**Claude follows most of my layout but drops a piece here and there. I describe the layout loosely in a paragraph. What should I change?**

Replace the loose description with a precise definition of the output format. You can write it as JSON, as XML or as a custom template of your own design. The purpose of that precision is to get Claude to follow every formatting element you require. A custom template for release summaries might read:

```text
VERSION: <number>
HIGHLIGHTS:
- <one line each>
KNOWN ISSUES:
- <one line each>
```

Put each heading, field and list you need into the definition. One exception: for JSON that must follow a schema, use structured outputs instead of prompting, unless you need more flexibility than a schema allows.